# Design note: why MCP keeps the Core Maintainer group small

SEP-2148, the MCP Contributor Ladder (a Final process proposal created on 2026-01-15), gives Core Maintainers final decision-making authority over the technical direction of the Model Context Protocol (MCP). It calls the role the highest level of trust in the community.

**The constraint.** The role is limited on purpose, so the technical vision stays coherent as the project scales. When Core Maintainers run short of bandwidth, the remedy is clearer delegation to Maintainers, Working Group Leads and Interest Group Facilitators, not more Core Maintainers.

**What the role concentrates.** Core Maintainers give final approval on breaking changes and major spec revisions, vote on SEPs (Specification Enhancement Proposals) and in governance, approve Maintainers, and hold administrative rights to every MCP GitHub repository. `MAINTAINERS.md` lists them as Core Maintainers.

**What the role owes.** They settle contested or cross-cutting technical issues, steward the project's vision and design principles, and make governance and policy decisions. They represent MCP externally, handle succession planning and community health, ensure restraint and sustainability as the protocol evolves, and take part in Core Maintainer meetings and meetups.

**How entry is controlled.** A candidate needs sustained contribution as a Maintainer or in similar roles over at least 6 months, demonstrated judgment on complex project-wide decisions, trust and respect across organizational boundaries, and deep commitment to MCP's long-term success. A majority of Core Maintainers nominates and Lead Maintainers (the founders' role, with ultimate authority) approve, or Lead Maintainers appoint directly. When weighing candidates, Core Maintainers should ask whether the group represents the breadth of the ecosystem, including enterprise adopters that deploy MCP in production.